**`pattern` in a strict tool: which error means what**

The `pattern` field holds a regular expression in the schema of a strict Claude API tool (one with `strict: true`), and it can cause two request-time errors. In both messages, `...` stands for varying text.

- `Invalid regex in pattern field: ...` results from a lookahead, a lookbehind or a syntax error. Remove the lookahead or lookbehind and correct the syntax.
- `Unsupported regex feature in pattern field: ...` results from a feature that strict mode can't compile, such as a backreference, a word boundary or a large `{n,m}` range. Simplify the pattern.